# Ticket: prepare the Java integration for bearer-token keys

**Background.** The Anthropic Java SDK release for API version `2026-10-21` puts the API key in `Authorization: Bearer <key>`, the header that `authToken` already uses. It previously used `X-Api-Key`. This ticket splits the follow-up into three tasks.

**Task 1: list where keys are configured.** Five places are affected: `apiKey` on the `AnthropicOkHttpClient` builder, on the `AnthropicOkHttpClientAsync` builder and on the `AnthropicBackend` builder, the `ANTHROPIC_API_KEY` environment variable, and the `anthropic.apiKey` system property. Check launch scripts as well as Java files, since the last two can be set outside the code.

The cloud platform builders can be ticked off without edits. `apiKey` on `FoundryBackend` continues to go out as `x-api-key`. On `AwsBackend`, `BedrockBackend` and `BedrockMantleBackend`, `apiKey` was a bearer token before this release.

**Task 2: handle the proxy that reads `X-Api-Key`.** Ask its owners whether it can read `Authorization`. If it can't, set the header on the builder with `putHeader`, and do so in place of the `apiKey` call:

```java
AnthropicClient client = AnthropicOkHttpClient.builder()
    .putHeader("X-Api-Key", apiKey)
    .build();
```

**Task 3: update in-process readers of the header.** Middleware, log filters and test stubs in our program that read `X-Api-Key` will find no key there on requests from clients configured through the five places in task 1. Point them at `Authorization`.

**Done when** every client is recorded as moved, unchanged or using `putHeader`, and the test stubs expect the header that each client sends.